Two weeks before a ticketing site's festival sale, its developer needs more throughput for the support chatbot, and finance asks who will send the bill. The chatbot uses Claude Models on Google Cloud (Google managed), which Google operates as part of Agent Platform.

Both answers point to Google Cloud. It manages rate limits and quotas for this offering, and its "Quotas for Anthropic Claude models" page explains how to request a quota increase. Google Cloud also sends the invoice and governs data handling.

For the budget estimate, the developer takes prices from Google Cloud's Generative AI pricing page and checks the endpoint type, since prices depend on whether traffic goes to a global, multi-region, or regional endpoint. On Claude 4.5 and later models, multi-region and regional endpoints cost 10 percent more than global endpoints.